A systems administrator at a manufacturing conglomerate is handed a key that has no organization of its own. She is adapting a colleague's script for looking up MCP servers, and that script never says which organization to read.

Her version has to say it every time. On the Claude API's Get Connector endpoint, `GET /v1/organizations/connectors/{connector_id}`, the `organization_id` query parameter is optional in general, but a key with no organization of its own must always pass it, as a UUID or an `org_`-prefixed ID:

```bash
curl "https://api.anthropic.com/v1/organizations/connectors/$CONNECTOR_ID?organization_id=$ORGANIZATION_ID" \
    -H 'anthropic-version: 2026-10-21' \
    -H 'anthropic-beta: ce-connectors-2026-09-16' \
    -H "Authorization: Bearer $ANTHROPIC_API_KEY"
```

A value in neither form returns a 400. The Connectors API is in beta for Claude Enterprise organizations only; Claude Platform (Claude Console) organizations and organizations with HIPAA readiness enabled do not have it.